Two separate questions arise when Claude works with tools: where the tool schemas and functions come from, and how Claude calls them. The second question is the subject of tool use. The first can be answered by servers that supply the schemas and functions predefined, which are MCP servers under the Model Context Protocol (MCP). Treating MCP and tool use as the same thing is a common misconception; they are complementary.